Regranting access in Claude Platform's Verification Portal fixes a refresh that reports “Couldn’t verify access”, and it reuses the linking flow. Click **Link account** on the **Linked accounts** page and enter the same account; for a Google Cloud project, that means the project ID, not the number that the page lists. Run the setup shown, click **I’ve granted access**, then click **Verify**. The access might have been removed, never set up, or set up in a way that the portal no longer accepts.